A library consortium wants subject tags for its backlog of e-books, on a fixed grant. The developer assumes that the older Claude Haiku 4.5 must be the cheapest choice simply because of its age.

Base prices per million tokens (MTok) say otherwise:

| Model | Input / output |
| :-- | :-- |
| Claude Haiku 5.5 | From $0.10 / $0.50 |
| Claude Haiku 4.5 | $1 / $5 |
| Claude Sonnet 5.6 | $2 / $10 |
| Claude Opus 5.6 | $4 / $20 |
| Claude Fable 5.2 | $8 / $40 |

The lowest figures belong to Claude Haiku 5.5, though they are "from" prices, so the developer should consult the full price list. Sending the backlog as Batch API requests takes 50% off. On Claude Haiku 4.5, that discount covers both input and output and brings the rates to $0.50 / $2.50 per MTok.